**To restart or not, on a server with no database**

An indie developer hosts a story-writing agent on a small self-hosted Claude Managed Agents server that has no database. After a sandbox leaked a key, he revoked and replaced it. Now he wonders whether a connection opened earlier with that key has closed.

It may not have. Event streams that a leaked key or a worker token opened can stay open until you restart the servers. Restarting has a serious price in his setup, because a restart erases a server that has no database. He has to choose between a stream that may remain open and losing the server's contents.

Streams opened with a single sign-on token behave differently. Such a stream ends a minute after the token expires.